**Q: When `k12-lesson-differentiation` tiers a social studies lesson, each group gets its own learning objective, right? An easier one for the below-level students?**

No. The teacher plan template in Anthropic's `k12-lesson-differentiation` skill has a single learning objective, preserved from the lesson being adapted and kept the same across the Below, At and Above tiers.

The Differentiation Overview that follows it is one short paragraph of at most 3 sentences. It covers four things: the approach, the entry point for source complexity, the primary scaffold type, and the essential question, which is also preserved across tiers. Standards in the overview are cited by code plus a gist of at most 10 words, because the target standard already appears verbatim in the plan's header.